**I'm new to administering Claude Code. How do I stop versions below 2.1.285 from launching, and can I cap the top end too?**

For the lower bound, add this to `managed-settings.json`, the settings file your organization deploys:

```json
{
  "requiredMinimumVersion": "2.1.285"
}
```

Claude Code then won't start on any version under 2.1.285. To allow only a range, combine that key with `requiredMaximumVersion`, which sets the newest version permitted to start:

```json
{
  "requiredMinimumVersion": "2.1.285",
  "requiredMaximumVersion": "2.1.345"
}
```

With both in place, startup is blocked below 2.1.285 and above 2.1.345. Each key requires Claude Code v2.1.163 or later and takes effect only in managed settings.